**Q: Core skills in Anthropic's internal sales plugin?**

Two skills anchor the sales team plugin that Jared Sires ships with Claude Cowork, according to Anthropic's June 5, 2026 article. The first, `/customer-context`, pulls a 360-degree account view in about 90 seconds across all the connected sources: Salesforce, Intercom, Gong, Google Calendar, Gmail, Google Drive and BigQuery. The second, `/pipeline-management`, surfaces at-risk deals, forecasting guidance and progression recommendations. The plugin holds 20-plus skills in total, and roughly 80 percent of Anthropic's sales org was using it within months of its launch.